The session memory prompt in the Claude Cookbook's January 2026 compaction recipe asks Claude for analysis in `<think>...</think>` tags ahead of the conversation summary. Separating such tagged blocks from the remaining text takes the Python regular expression shown here. The recipe packages it as `remove_thinking_blocks`, which hands back two strings, the text without the blocks and the concatenated blocks that were taken out.

```python
import re

cleaned = re.sub(r"<think>.*?</think>\s*", "", text, flags=re.DOTALL).strip()

# through the helper
cleaned, removed = remove_thinking_blocks(text)
```